`onWindowMsgNotification` is the callback through which an app in Custom UI mode of the Zoom Meeting SDK for Windows receives input that lands on video. It exists because the SDK's child HWND has its own WndProc (window procedure) that intercepts input messages, so the parent window's WndProc never sees mouse or keyboard events on the video area. Clicks on video, such as clicking a participant to select them, must be handled in this callback and not in the parent WndProc.